Student information is covered by Anthropic's K-12 Data Processing Agreement, and model training is ruled out as a use of the product's data. Anthropic stated both points on August 28, 2026, when it extended its K-12 product to U.S. schools and districts. The product they apply to is Claude for Teachers.